**Q: I hand-edited my Claude Code settings, and now `/model` says it couldn't save my default because the file `isn't valid JSON`. Did Claude Code wipe or rewrite my file? Won't it just repair it?**

Neither happens. That reason means your user settings file, `~/.claude/settings.json`, doesn't parse. Claude Code leaves the file exactly as it is, because it won't overwrite content that it can't read back. The model you picked applies to the current session, but it wasn't saved as your default, so the next session would start on the old value. Open `~/.claude/settings.json`, correct the syntax error, and then switch models again so the pick can be saved.